**Q: Does grant-rfp-writer really count some wins as mistakes? I heard it warns small organizations off contracts they could land.**

Yes, when the organization cannot deliver the work. The grant-rfp-writer skill in Anthropic's small-business plugin lists winning something undeliverable among its gotchas. The reason it gives is that bad performance damages the past performance record, the history of completed work, which is the asset that wins later awards. For a small organization, the skill says, one bad record closes a lot of doors for years. Its bad example is bidding because the dollar figure is attractive and worrying about staffing later, and its remedy is to check capacity during the go/no-go, the decision on whether to bid.